The pilot is over, and a contractor named Ines is cleaning up a client's cluster. Her habit from other projects is a single uninstall command per chart, and she expects it to clear everything away.

With Claude Managed Agents sandboxes on Kubernetes, that habit is unsafe. The sandboxes that the dispatcher made for sessions, along with their volumes, are not part of the `cma-sandboxes` Helm release. The chart's network policies are part of it, and they are what confine a running sandbox. Running `helm uninstall` alone therefore takes the policies away and leaves those sandboxes running, free to reach the metadata server, the cluster's API endpoint and the private ranges.

The policies must go after the last sandbox. Ines first stops the dispatcher, deletes the sandboxes and confirms that they are gone, and only then uninstalls the release.